A common mistake in a TypeScript client for Claude Managed Agents (beta) is to leave the event loop at the first `session.status_idle`. A session also goes idle when the next move belongs to the client, and a loop that quits then abandons a turn that is still open. The fix is to inspect why the session stopped and to keep streaming when it is waiting for the client. That case is marked by `event.stop_reason.type` being `"requires_action"`; an idle event with any other stop reason ends the turn.